About 6–9k words, counting tables, is the length set for a complete report on whether a registered clinical trial will meet its goal. That budget holds five parts in sequence: a brief Summary, a single narrative, an appendix, the parameter table of the simulation model, and a short Methods note. No room is given to a primer on methods, a standalone analysis essay or analytical chapters of their own. This layout is prescribed by `prompts/STYLE_GUIDE.md`, the report style guide in Anthropic's clinical-trial-forecast skill.